Claude's exercise research is a starting point for discussion with a healthcare team, not a replacement for professional guidance. Before beginning any routine that Claude has researched, and especially one for injury recovery or pain management, the user should show it to a doctor or physical therapist. That professional can confirm the exercises are appropriate for the specific condition, suggest modifications based on their assessment, and warn about movements to avoid.